Claude Platform on AWS moves authentication and access to AWS. Requests authenticate in one of two ways: with AWS credentials, or with API keys generated in the AWS Console. The Claude Console is not where those keys are generated. Organization membership follows the same pattern, since you manage it in AWS IAM and not in the Claude Console.